**What a new-role intake request covers in Claude Cowork**

A hiring manager needs four things settled for a new position: what the person will own, must-have versus nice-to-have skills, the level and reporting line, and what good looks like at 90 days. One request to Claude Cowork covers all four. It announces that a role is opening on the team, asks to be walked through the intake, invites pushback on vague answers, and ends by requesting the role spec "in our standard format" plus a list of "what's still open for the recruiter." This is the recommended prompt in the "Open a new role" use case.